Agent Skills, the folders of instructions, scripts, and resources that extend Claude through the Claude API, are not covered by zero data retention (ZDR) arrangements. Both Skill definitions and the execution data from running Skills are kept according to Anthropic's standard data retention policy, so the feature is not ZDR-eligible.